**The `betas` argument in the Anthropic Terraform provider**

`betas` is an argument on some `beta_` resource types in the Anthropic Terraform provider, and it lists additional beta headers to send. Each `beta_` type, such as `anthropic_beta_agent`, calls a beta API, and the provider already sends any beta header that every call to that API needs. Use `betas` for a header beyond those, for example one that only a single argument needs. The argument is usable only on types that have it.